# Textbook passage: the current Claude model lineup as a ladder

A request to the Claude API names its model with a short string called the model ID. Four current models exist, and they share a base: each accepts text and images as input, produces text as output, works in multiple languages, and supports tool use. Their strengths and prices are what set them apart. Prices are quoted per MTok, one million tokens.

| Model | Model ID | Role | Input / MTok | Output / MTok |
| --- | --- | --- | --- | --- |
| Claude Haiku 5.5 | `claude-haiku-5-5` | Fastest | From $0.10 | From $0.50 |
| Claude Sonnet 5.6 | `claude-sonnet-5-6` | Everyday tasks | $2 | $10 |
| Claude Opus 5.6 | `claude-opus-5-6` | Complex projects | $4 | $20 |
| Claude Fable 5.2 | `claude-fable-5-2` | Most capable | $8 | $40 |

A developer who is unsure should enter the ladder at the third rung. Claude Opus 5.6, built for long-running agentic coding and knowledge work, is the advised first choice for most workloads.

Climbing to Claude Fable 5.2 doubles both the input and the output rate. The climb is justified by demanding reasoning, by long-horizon agentic work, or by evals (a team's own quality tests) that Claude Opus 5.6 still misses when run at higher effort.

The lower rungs serve different needs. Claude Sonnet 5.6 gives the best combination of speed and intelligence. Claude Haiku 5.5 is meant for high-volume, latency-sensitive tasks, and its two figures are starting prices, as the word "from" signals.

One caution applies to the top two rungs. An organization that uses zero data retention should review the data retention requirements before selecting Claude Opus 5.6 or Claude Fable 5.2.